A publisher's tooling team lets editors query the manuscript tracker through Claude. A colleague raises two worries about the leg from Anthropic into the office network: could a system that logs traffic see the requests, and could a mix-up deliver them to some other company?

The TLS session of an MCP tunnel in Claude Enterprise addresses both. It is the encryption running from Anthropic to the publisher's proxy, and that hop carries MCP requests along with the credentials inside them. A system that merely forwards or logs the hop, such as Anthropic's content delivery network (CDN), can't read the requests or their credentials there. A routing fault can't send a request to another customer's proxy.

The coverage ends at that single hop. Between an editor's app and Anthropic, the CDN can still read tool data, and an `http://` route leaves the stretch from proxy to MCP server unencrypted.